The content-strategy skill in Anthropic's Small Business plugin cautions Claude against confusing correlation with causation. If sales data shows a product peaked in March, March marketing did not necessarily cause the peak, because it might reflect seasonal demand. Pushing hard on a slow-moving product just because it sold well once wastes creative energy, the skill says. Claude is told to check whether the peak is seasonal or a one-off spike. A seasonal peak means positioning the product for the same month next year, while a one-off spike is not something to over-index on.